The Batch API accepts requests of up to 256 MB on the first-party Claude API. That is twice the 128 MB allowed by the Messages API and the Token Counting API, and less than the Files API's 500 MB. Going over any of these maximums yields a 413 `request_too_large` error, which Cloudflare returns before the request reaches the API servers. The numbers are stated for the first-party API; for other platforms, consult the API overview.